**Is `login_scopes` where I decide who's an admin or a developer on self-hosted Claude Managed Agents?**

No, that mapping belongs to `roles`, which assigns `admin`, `developer`, or `user` from the groups in a token. The `login_scopes` field serves terminal login. It names the scopes your identity provider needs in order to issue a token whose audience the server accepts, meaning the token's `aud` claim is one of the values in `audiences` for the same issuer entry.

```yaml
audiences: [api://cma-server]
login_scopes: [openid, cma-server.access]
```

So start from your `audiences` list and ask which scopes make your provider put one of those values in `aud`. Those scopes go in `login_scopes`. Both fields sit in the issuer entry under `auth.issuers`, and you restart the servers after adding `login_scopes`.